Paxton Legal Research, the read-only connector that Paxton lists in the Claude marketplace for researching U.S. law, provides five tools. Two of the names begin with `get_` and three begin with `search_`:

```
get_citator_info
get_source_text
search_administrative_decisions
search_case_law
search_legal_research
```

The connector as a whole searches U.S. statutes, regulations, rules, case law, and indexed EEOC and NLRB decisions.